Only the text fragments of a Claude Messages API stream are worth printing to a console, so a Java pipeline narrows the events twice before output. One `flatMap` applies `event.contentBlockDelta().stream()`, and the next applies `deltaEvent.delta().text().stream()`.

```java
try (StreamResponse<RawMessageStreamEvent> streamResponse = client.messages().createStreaming(params)) {
    streamResponse.stream()
        .flatMap(event -> event.contentBlockDelta().stream())
        .flatMap(deltaEvent -> deltaEvent.delta().text().stream())
        .forEach(textDelta -> System.out.print(textDelta.text()));
}
```

What survives are text deltas, each with a `text()` accessor. The unfiltered items read from `streamResponse.stream()` have the Anthropic Java SDK type `RawMessageStreamEvent`.